Whatever identifier you choose for the model calls of your self-hosted Claude Managed Agents server may end up at a provider beyond your gateway or proxy, since the request-body field holding it can follow a forwarded call. Left alone, that field carries a generic label common to every server, `cma-server`, which points to no deployment, user, or session. The field is `metadata.user_id`, and on calls that include it, the setting that overrides the label is `inference.metadata.user_id`.